An auction site keeps its own async Python poller for an agent that writes lot descriptions, and no single check may stall the bidding worker for more than 20 seconds.

For a hand-rolled raw-HTTP loop over Claude Managed Agents events, the deadline has to live outside the HTTP library, since `httpx` and `requests` read timeouts reset on every byte. The approach is to track `time.monotonic()` at the loop level and cancel any request that exceeds the time budget, using a watchdog thread or `asyncio.wait_for()` around async httpx:

```python
deadline = time.monotonic() + 600
while time.monotonic() < deadline:
    try:
        response = await asyncio.wait_for(
            http.get(f"/v1/sessions/{session_id}/events"),
            timeout=20,
        )
    except asyncio.TimeoutError:
        break
    await asyncio.sleep(5)
```

Here `http` is an already configured async httpx client. Where possible, the SDK's `client.beta.sessions.events.list()` is preferred, as it handles timeout and retry.